Nobody has to write the token exchange call by hand when an application uses the Anthropic SDK with Workload Identity Federation on Claude Platform. Given no constructor arguments, the SDK can assemble the request to `POST /v1/oauth/token` from the environment. It needs a federation rule, an organization and an identity token, all present together; a workspace value neither enables nor blocks this path. The required names are `ANTHROPIC_FEDERATION_RULE_ID`, `ANTHROPIC_ORGANIZATION_ID` and either `ANTHROPIC_IDENTITY_TOKEN_FILE` or `ANTHROPIC_IDENTITY_TOKEN`, while the workspace goes in `ANTHROPIC_WORKSPACE_ID`.

```bash
export ANTHROPIC_ORGANIZATION_ID="<organization UUID>"
export ANTHROPIC_FEDERATION_RULE_ID="fdrl_..."
export ANTHROPIC_IDENTITY_TOKEN_FILE="/var/run/secrets/anthropic.com/token"
```